The founder of a small design studio wants to know how dependent she is on her biggest clients. Her list, exported from QuickBooks and sorted by sales, shows one client at the top and then a second line beginning "Total for" with the same client's name.

Anthropic's Small Business plugin explains this in its business-pulse skill. For a customer with sub-customers or jobs, the QuickBooks sales-by-customer summary returns a parent summary row and a total row with the identical figure. A ranking built straight off those rows therefore lists the customer twice, once under its own name and once as "Total for" that name.

The skill says that every concentration figure computed from those rows, meaning the share of sales tied to top customers, is overstated. It tells Claude to drop the total rows first and keep the parent summary row.